Every Monday, a maintainer gives her coding agent the same instructions against the same repositories. She would rather set this up once and have it happen without her starting it.

Claude Code has a feature for recurring work, currently in beta. She saves a prompt, her repositories and her plugins one time. Claude Code then runs them in the cloud, started by any of three triggers: a schedule, an API call, or a GitHub event firing. A schedule suits her Monday job.

Each run is a full session. She can open it, follow what it is doing and steer it.